The Merchkit plugin for Claude has its full documentation at https://docs.merchkit.com/developers/mcp. Merchkit's listing in the Claude marketplace gives this address after its description of what the plugin does, who it is for and what it requires. The plugin connects Claude to a live Merchkit product catalog so that users can work on it in conversation.